Changing a sub-agent's thinking effort means editing the `effort:` line in a copy of its file, taken from the plugin's `agents/` folder and placed in `~/.claude/agents/` with the `name:` line untouched; the copy then overrides the plugin's version. Choosing a different run folder uses `DIR=path`, written ahead of the problem, as are `siege` settings like `MAX_ROUNDS=8` from the list in its SKILL.md. These are the customization routes for math-proof, Anthropic's mathematics plugin for Claude Code.